**Setting up the Research Desk app**

The Research Desk app, part of Anthropic's Claude Managed Agents workshops on GitHub, is set up by cloning anthropics/cwc-workshops, moving into `research-desk`, installing dependencies and copying the example environment file. Two values are filled in within `.env.local`: `ANTHROPIC_API_KEY` and `EDGAR_IDENTITY`. The dev server then serves the app at http://localhost:3100.

```bash
git clone https://github.com/anthropics/cwc-workshops.git
cd cwc-workshops/research-desk
npm install
cp .env.example .env.local     # fill in ANTHROPIC_API_KEY and EDGAR_IDENTITY
npm run dev                    # http://localhost:3100
```